**I maintain a library and can't know which cloud my users pick. What tracing can I promise?**

*It wraps the Anthropic SDK, and people deploy it all over. I want a README claim that's true for everybody.*

Promise spans for Messages API calls. The Messages API is the one API for which the Anthropic SDK's OpenTelemetry tracing is listed as available on every supported platform: the Claude API, Claude Platform on AWS, Amazon Bedrock, Amazon Bedrock (bedrock-runtime), both Claude Models on Google Cloud offerings (Anthropic managed and Google managed), and Microsoft Foundry. All models are covered on each.

Managed Agents needs a qualifier in your README, since SDK tracing for it is listed on only three: the Claude API, Claude Platform on AWS, and Claude Models on Google Cloud (Anthropic managed).